Users of a legal-forms website type free-text questions into a help box. Rejecting every doubtful question angers honest customers, while letting doubtful questions through hides the few people who keep probing the rules. A single on/off switch cannot serve both cases.

Claude does not have to give a yes/no moderation verdict. The developer can define several categories that represent different risk levels and have Claude assign one to each question. Those levels become a dial for how aggressively the site moderates.

One workable policy handles the two problems separately. Queries that Claude rates high risk are blocked automatically. Medium-risk queries are counted per user, and a user with many of them is flagged for human review. If the site later wants stricter or gentler treatment, the developer changes which levels trigger which action.